**`--restricted` and the classifier in Claude Code**

`--restricted`, a launch flag that needs Claude Code v2.1.248 or later, removes the classifier's ability to approve writes to protected paths. The classifier is the model that reviews actions in place of the user in auto mode, and protected paths are the locations that hold repository state and Claude's own configuration, such as `.git` or `.claude`. Normally `auto` mode routes these writes to the classifier for a decision. In a session started with `--restricted`, the classifier can't approve them.